An empty `input` of `{}` at the opening of a streamed tool call is expected in the Claude Messages API, because the arguments are delivered afterward as deltas. What a client can read at that point is which tool Claude is calling (the `name`, for instance `get_weather`) and the identifier of the call (the `id`, for instance `toolu_01T1x1fJ34qAmk2tNTrN7Up6`). Both values arrive in the `tool_use` block's `content_block_start` event.